Anyone looking for instructions on how to run the evaluation for Anthropic's cookbook guide on classification should read `evaluation/README.md`, a path relative to `capabilities/classification/` in the claude-cookbooks repository on GitHub. The same `evaluation/` directory contains the evaluation scripts for that guide, "Classification with Claude," and they are scripts that use Promptfoo.